Green checkmarks fill a library consortium's status board, which marks a Slack channel healthy whenever the model and run location for Claude come back filled in.

That test is weaker than it looks. The Claude Tag API, in beta for Claude Enterprise organizations only, checks the `model` setting (the default model for sessions) and the `environment_id` setting (where sessions run) only when they are written. If the model or the environment changes afterward, responses keep returning the stored value. An `env_` ID that was accepted months ago can still appear after its environment has been archived, although writing an archived environment returns `400`.

The developer relabels the column "configured" instead of "healthy" and treats a returned `model` or `environment_id` as what was stored, not as proof that it remains valid.